**I'm new to Projects in Claude Code. The thread list has headings like "Landing" and "Idle". What do they all mean?**

The **Threads** tab of the Overview pane sorts threads, the sessions Claude runs for your tasks, into six groups by state:

- **Ready for review**: the pull request is open and awaiting review.
- **Waiting on you**: the thread needs your reply or approval, or it failed.
- **Working**: the thread is still running.
- **Landing**: the pull request is queued to merge, or approved with auto-merge on.
- **Idle**: the thread finished and isn't waiting on anything.
- **Resolved**: the thread is marked done.

A failed thread has no group of its own, so look for it under **Waiting on you**. Projects are in public beta on Pro, Max, Ultra, Team, and Enterprise plans.